Hal, an IT administrator, ran a text comparison between two late-2024 versions of Anthropic's Privacy Policy. Paragraphs had moved and Section 10 read differently, so he assumed that Anthropic had started handling data in new ways.

For these two edits, that assumption was wrong. The update effective December 17, 2024 clarified potential areas of ambiguity in the earlier wording of Section 10 (Legal Bases for Processing). Anthropic called these non-substantive clarifications, meant to better describe its current practices, and said that they did not stem from any changes to its data processing activities. The update also reorganized some sections to make the content easier to read, again without changing the substance of any disclosure. The reorganization accounts for the moved paragraphs that Hal's comparison flagged.